An open-source maintainer named Elena wants the applications that use her GitHub tool server to start it with one short command. She asks what her package needs for that to work.

The SDK v2 guide in Anthropic's mcp-builder skill names two pieces that let hosts launch a TypeScript MCP (Model Context Protocol) server this way. One is a `bin` entry in package.json pointing to the build output's entry point:

```json
"bin": { "{service}-mcp-server": "dist/index.js" }
```

The other is this line at the top of `src/index.ts`:

```typescript
#!/usr/bin/env node
```

With both in place, hosts can run the server like this:

```bash
npx -y {service}-mcp-server
```

`{service}` stands for the name of the service being wrapped, so Elena's command is `npx -y github-mcp-server`.